**I thought MCP tools could only send text back to the chat. Is there any way to show a chart or a form?**

There is. MCP Apps, the first official extension to the Model Context Protocol (MCP), lets a tool return an interactive interface such as a chart, form or dashboard, rendered inline in the chat. As of Anthropic's April 22, 2026 article, the extension was supported in Claude.ai, Claude Cowork and many other AI tools. Anthropic says servers that ship MCP apps tend to see meaningfully higher adoption and retention than those returning text alone, and suggests using it to put a product's UI in front of agents or end-users when it matters.